**Design note: what a dependable Managed Agents custom tool client has to handle**

In Claude Managed Agents, Anthropic does not execute custom tools. The session hands your application an `agent.custom_tool_use` event with the inputs, expects a `user.custom_tool_result` back, and proceeds when all blocking calls are resolved (async tools let it stay `running` in the meantime). Much of the design effort goes into calls that need approval.

**The approval race.** The basic order after approval is to send `user.tool_confirmation`, run the tool, and send its result. A person can take time to decide, though, and an interrupt can close the call during that window. A client that follows only the basic order then runs a tool for a call that is no longer open.

**The echo as the gate.** For a client serving real users, execution should wait until the server echoes the `allow` on the stream. The HTTP status is no substitute: a confirmation sent for a closed call still gets a 200, and it simply never gets echoed. The echo may wait on the turn's earlier calls, so those must be answered independently of it.

**State after a reconnect.** The `ask` value stays on a call even after approval. A reconnecting client therefore looks through the session's events for its own confirmation, and on finding one sends only the result.

**An SDK alternative.** Python, TypeScript and Go offer a session tool runner that executes the calls for you. It passes over denied and closed calls, serves subagents, reconnects, and retries its sends.